**Q: We just received a demand letter. Could Claude use Mitratech Legal to start a new matter from it, or is the plugin only for looking things up?**

The plugin does more than look things up. According to its Claude marketplace listing, Mitratech Legal lets Claude prepare a new matter in Mitratech TeamConnect from a document, and the listing gives a complaint or a demand letter as examples of such documents. The listing also says Claude can create records and update fields in TeamConnect. Those steps change data, and the listing states that Claude asks for your approval before any tool that creates, changes or deletes a TeamConnect record.